The second guardrail in the Zoom plugin's macOS Join/Start Pattern concerns delegate callbacks in a Zoom Meeting SDK app. It reads: "Validate delegate callbacks under both default and custom UI." The check therefore covers two cases, the default user interface and a custom one. Meeting delegates also appear in the pattern's attendee join flow, where the required ones are registered before user interaction. The plugin is published in Anthropic's knowledge-work-plugins GitHub repository.